**The hundred-input ceiling on reviewable Claude eval sets**

The upper end of the recommended size for a first eval of a Claude-powered app, about a hundred inputs, marks the limit of what the app's owner will really read. Well past that count, the owner tends not to review every case, and the sign-off on the inputs loses its point. Larger sets are still workable with a different review method: the owner reads a stratified sample (cases drawn from each category in the set), and programmatic checks cover the remaining cases.